A line such as `1.5K\t/memories/customer_service_guidelines.xml` describes one stored entry by size and path, separated by a tab. Lines of this form, one for each entry, follow the opening text "Here're the files and directories up to 2 levels deep in /memories, excluding hidden items and node_modules:". Together they make up the example `tool_result` content an application sends when Claude runs `view` on the `/memories` directory through the Claude API's memory tool, available on Claude 4 and later models.